# Decision guide: which `web_fetch` attribute fits the need?

The `anthropic_beta_bedrock_agent` resource in the Anthropic Terraform provider, a public beta, defines a Managed Agents agent on Amazon Bedrock. Its `web_fetch` tool is tuned under `tools.agent_toolset_20260401.configs.web_fetch`, where six attributes are available and none is required: `allowed_domains`, `blocked_domains`, `enabled`, `max_content_tokens`, `permission_policy` and `url_sources`. The questions below point to the right one.

**Should Claude have the tool at all?** Set `enabled`. This Boolean determines whether `web_fetch` is enabled and available to Claude, and it takes precedence over `default_config`, the configuration applied to every tool in the set. The `grep` and `read` tools follow the same rule.

**Are there particular hosts the tool must never reach?** List them in `blocked_domains`, a list of strings. A URL is never fetched when its host is a listed domain or a subdomain of one. Choosing this attribute rules out `allowed_domains`, as the two cannot be used together.

**Should long pages take up less context?** Use `max_content_tokens`, a number giving the most tokens of fetched text content to include in context per call. It has no effect on binary content, PDFs for example.

**Does it matter where a URL came from?** Configure `url_sources`, which selects the sources that contribute fetchable URLs. Leaving it out permits all sources.

A `configs` entry that answers the first three questions looks like this, with 5000 as a sample value:

```terraform
{ web_fetch = {
  enabled            = true
  blocked_domains    = ["ads.example.com"]
  max_content_tokens = 5000
} }
```

Because this entry has no `url_sources`, no source of URLs is excluded.